**Q: Could an admin lock our Claude Models on Google Cloud (Anthropic managed) workspace to US inference, so developers needn't think about it?**

Not on that platform. Every workspace on Claude Models on Google Cloud (Anthropic managed) allows all inference geos and has `"global"` as its default inference geo, and the Claude Console displays both settings as read-only. A request that omits the parameter therefore uses `"global"`, where inference may run in any available geography.

To get US-only inference, set `inference_geo: "us"` on each request, using a Claude 4.6 or later model. The response's `usage.inference_geo` field shows where inference ran.

Workspace geo, the separate setting for storage at rest and endpoint processing, can't be configured there either. Every workspace uses `"us"`, and the **Workspace geo** field doesn't appear in the Console.